Roof inspectors upload drone photos to a reporting tool that passes them to Claude Fable 5.1 as links. A background job recompresses older photos at the same address. The team's script compares consecutive requests, finds them consistent, and concludes that the model's earlier reasoning is safe.

A client-side diff cannot settle that. Under preserved thinking, each `thinking` block must match the conversation that produced it, and the diff sees neither the media bytes behind a URL nor an edit in a part of the request that the capture left out. It can also err the other way and flag a change that the Claude API tolerates.

The API's response has neither weakness, which makes it the only ground truth. On a test slice, the team sends the beta header `thinking-binding-controls-2026-08-01` with `prefix_mismatch_behavior` set to `"drop_block"` under `thinking.block_binding`, then reads the dropped blocks from `input_transformations`.